Regional pages at `north.example.com` and `south.example.com` load fine for a ski-conditions agent, while the resort group's main address, `example.com`, stays blocked. The developer had written a single wildcard entry and assumed it covered the whole domain. In a Claude Managed Agents environment with `limited` (deny-by-default) networking, entries in `allowed_hosts` follow two matching rules. `*.example.com` matches every subdomain of `example.com`, but not `example.com` itself. A bare hostname matches that exact host, so `example.com` does not match `www.example.com`. Neither form includes the other, and an agent that needs the main address plus all its subdomains needs both entries:

```json
{
  "networking": {
    "type": "limited",
    "allowed_hosts": ["example.com", "*.example.com"]
  }
}
```

An agent that only reads one regional page could list `north.example.com` alone and leave the rest of the domain closed.